**Asking Claude a question when your hands are busy**

A site foreman at a construction firm, whose company uses Claude for Work, walks between buildings with a clipboard in one hand and his phone in the other. He wants Claude's help drafting a daily progress note, but tapping out a long request with one thumb is slow and full of typos.

The Claude mobile apps offer dictation for this. Dictation lets him speak his prompt to Claude instead of typing it. A prompt is the message or instruction sent to Claude, so anything he would have keyed in, such as a list of finished tasks and a request to turn them into a tidy note, he can say aloud. He doesn't need a separate voice recorder or a transcription tool to get his words to Claude, because dictation in the Claude mobile apps takes speech as the input.